Keeping Claude out of a Slack channel does not require waiting until somebody invites it. For just one channel, the `Enable Claude Tag in this channel` switch belonging to that channel handles it. For any set of matching channels, where an invitation should have no effect, the tool is a Blocked channel pattern in the Advanced settings of Claude Tag. Organizations on a Team plan that want Claude Tag restricted to selected channels rely on these patterns as well.